The notes folder of a museum's cataloging agent has turned into a junk drawer. It holds three versions of the same rule about dating ceramics, copies of code already in the repository, and one note that proved false. The agent runs on Claude Fable 5, and its developer wants the notes to stay useful.

A short memory prompt sets the housekeeping rules:

```text
Store one lesson per file with a one-line summary at the top. Record corrections and confirmed approaches alike, including why they mattered. Don't save what the repo or chat history already records; update an existing note rather than creating a duplicate; delete notes that turn out to be wrong.
```

Each clause answers one of the museum's problems. Duplicates become updates to a single note, material already in the repo or chat history stays out, and wrong notes get removed. Approaches that worked are saved alongside corrections, each with its reason.